**When a coding agent's change is larger than the request**

A developer asks a coding agent for one loosely specified feature and gets back a change that also repairs neighboring code, adds behavior nobody asked for, or includes surplus test files. This pattern can occur with Claude Fable 5.1 on open-ended implementation tasks. The remedy is a prompt instruction that spells out what does not belong in the change. Such an instruction, in the form Anthropic recommends, substantially cuts the extras and the amount of test code committed without measurably affecting how often the task succeeds.